**What operations does the Claude API give me for handling service accounts inside a workspace?**

The beta organization API of the Claude API has five Service Accounts endpoints, each treating a service account as a member of a workspace. They are List Service Account Workspace Members, plus Create, Get, Update and Delete Service Account Workspace Member. Every one of them sits under the same base path:

```
/v1/organizations/workspaces/{workspace_id}/service_accounts
```

List and Create use that path as it stands. Get, Update and Delete append `/{service_account_id}` to address one service account. Whichever operation you call, it needs an OAuth access token carrying the `org:admin` scope, since Admin API keys are not accepted on these routes.